**Clicking a project card opened a chat instead of the project's page**

Reaching a project's page in Claude Desktop running in third-party (3P) mode begins at **Projects**, and the right click target varies by card. A card with no link beneath it leads directly to the page. Other cards go to the project's chat when clicked, and for those the way to the page is the link below the card, labeled **Folders and tasks**.